**Schemas and logs that don't suit a function call**

Database administrator Wen has a large schema document and a server log that keeps growing whether or not anyone is chatting. Her first draft of a Model Context Protocol (MCP) server wraps both in functions for Claude to call, and the design feels awkward.

The resources and prompts reference in Anthropic's `build-mcp-server` skill points her to resources: data identified by a URI that the host reads and loads into context. According to that reference, a resource beats a tool in three cases:

- large reference data (docs, schemas, configs) that Claude should be able to browse;
- content that changes independently of the conversation, such as log files and live data;
- anything where "Claude decides to fetch" is the wrong mental model.

Wen's schema matches the first case and her log matches the second, so both belong as resources.